**Which beta and version headers go with the Claude Tag workspace list?**

*I've got other Claude API calls working and was going to copy their headers over. What values does the Claude Tag Slack workspaces call use?*

The documented example for List Slack Workspaces (`GET /v1/organizations/claude_tag/slack_workspaces`), part of the beta Claude Tag API, sends these two headers together:

```bash
-H 'anthropic-version: 2026-10-21'
-H 'anthropic-beta: experimental-claude-tag-2026-10-21'
```

The `anthropic-beta` header names the beta, here `experimental-claude-tag-2026-10-21`, and `anthropic-version` carries `2026-10-21`. The same date appears in both values. The method marks both headers as optional, but these are the values its example uses, so compare them with whatever you copy from your other calls.